**We retagged a project halfway through the quarter. I assumed the report would put the whole quarter under the new value. Will it?**

No. Reports by project and project tag in the Usage and Cost Analytics API (beta, header `analytics-usage-cost-2026-08-24`) give each tag value that has usage or cost its own row. If the old value and the new value both have usage or cost in the range, the project appears twice, with the same project ID and different values.

Changing a value isn't the only trigger. Setting a tag value or removing one during the range splits the project across rows in the same way. This is expected behavior: matching IDs with differing values mean that the tag value was set, changed, or removed within the range.